# How to turn on file exchange with managed MCP servers in Claude Desktop on 3P

A managed MCP server is a connector that an administrator deploys to users' devices through the `managedMcpServers` key. From Claude Desktop 19.28495.1, Claude can send files to and save files from the `http` servers in that list that support it.

**1. Set the keys.** Both are off by default. `mcpFileUploadsEnabled` lets Claude send files from the session's folders, and in a task also files that the user attached. `mcpFileDownloadsEnabled` lets Claude save files that the servers offer for download. Put them in the managed configuration outside any server's entry, because each one covers every `http` entry:

```json
{
  "mcpFileUploadsEnabled": true,
  "mcpFileDownloadsEnabled": true,
  "managedMcpServers": [
    {
      "name": "internal-search",
      "transport": "http",
      "url": "https://mcp.example.corp",
      "oauth": true
    }
  ]
}
```

**2. Check where the keys apply.** Neither works in a HIPAA-ready organization on the Enterprise Admin Console, or in Code sessions on an SSH host. Code sessions in WSL need Claude Desktop 20.24353.0 or later for either key.

**3. Allow the file host.** When a server keeps its files at an `https` address on another host, add that host by its full name to your egress allowlist. Doing so also opens the host to Claude's shell commands and Web Fetch. In 19.56994.0 or later, a refused host is named in `main.log` in the logs directory.

**4. Tell users about the prompts.** In 19.56994.0 or later, Claude asks once before the first file it sends to a server and once before the first file it saves from that server's downloads. It asks even in **Auto mode** and bypass permissions mode. Later calls follow the tool's policy and the permission mode.